**Q: So I ran the same streamed, schema-constrained request against Claude Haiku 5.5 and a model newer than 5.5, and the Haiku stream arrived chopped much finer. Did I misconfigure something?**

Nothing is misconfigured. The size of the streamed pieces is one of the known differences between model generations for structured outputs, the Claude feature that constrains output to your JSON schema. Claude Haiku 5.5 belongs to the earlier group, made up of Claude Mythos Preview and every model with a version number of 5.5 or lower. Those models stream structured outputs in smaller pieces than later models do.

If one client serves both generations, write it without assuming a particular piece size, since the granularity depends on which model answers.